`SDKContextUsage`, the structured `/context` report exported by TypeScript Agent SDK v0.3.232 and later, has fields at two levels. `model`, `total_tokens`, `raw_max_tokens`, `percentage` and the optional `over_limit` describe the whole session, and `model` names the main loop's model, not a subagent's. `categories` has one `SDKContextUsageCategory` per row of the usage-by-category breakdown. `mcp_tools`, `memory_files`, `agents` and the optional `skills` attribute tokens to individual items.

```typescript
type SDKContextUsage = {
  model: string;
  total_tokens: number;
  raw_max_tokens: number;
  percentage: number;
  over_limit?: { tokens_over: number; kind: "hard_limit" | "compaction_window" };
  categories: SDKContextUsageCategory[];
  mcp_tools: { name: string; server_name: string; tokens: number }[];
  memory_files: { path: string; type: string; tokens: number }[];
  agents: { agent_type: string; source: string; tokens: number }[];
  skills?: { name: string; source: string; plugin_name?: string; tokens: number }[];
};
```